Once a Claude Managed Agents session is finished with, a TypeScript application has two separate operations available for it, and both take the session's ID. Archiving goes through `client.beta.sessions.archive(sessionId)`, while deletion goes through `client.beta.sessions.delete(sessionId)`. To get a listing of sessions first, the beta namespace also offers `client.beta.sessions.list()`.

```typescript
async function retire(sessionId: string, remove: boolean) {
  if (remove) {
    await client.beta.sessions.delete(sessionId);
  } else {
    await client.beta.sessions.archive(sessionId);
  }
}
```